**No route around connector tool rules**

Suppose an administrator in Claude for Government has turned off one connector tool and left another needing approval each time it is used. In Claude Desktop, the first tool is refused and the second waits for the user to approve the individual call, whether Claude invokes it directly or the request comes from somewhere else in the app, namely an artifact. Artifacts get identical treatment to Claude's direct connector calls.